**An unattended agent that reads a repository and never prompts**

A review that runs on a schedule has nobody available to answer a permission prompt, and it only needs to read code. The Claude Cookbook's scheduled repository reviewer (Claude Agent SDK, Python) meets both needs through `ClaudeAgentOptions`. Passing `cwd=str(repo)` places the agent inside the reviewed repository. Passing `tools=READ_ONLY_TOOLS`, a list holding `"Read"`, `"Glob"` and `"Grep"`, removes every write tool. With `permission_mode="dontAsk"`, anything not pre-approved is denied without a prompt. `system_prompt=REVIEWER_SYSTEM_PROMPT` carries the reviewer's instructions, and `model=MODEL` pins `claude-sonnet-5`. The helper that assembles these values is named `review_options`.

```python
def review_options(
    repo: Path,
    schema: dict[str, Any],
    max_turns: int,
    resume_session_id: str | None = None,
    service_dir: Path | None = None,
) -> ClaudeAgentOptions:
```